**What comes with Real City Map Design for Minecraft, and does any of it connect to an outside server?**

Pagespool's Real City Map Design for Minecraft plugin on the Claude marketplace lists two included components. The first is called "Pagespool for Arnis", and it is the one with a stated outside connection: it connects to `api.pagespool.com`. The second is named `real-city-map-design-for-minecraft`, and its description covers requests to bring a real town, city, neighborhood, street or landmark into Minecraft. The connection to `api.pagespool.com` appears on the listing only beside "Pagespool for Arnis".